**Even with Bedrock as the backend, my self-hosted Claude Managed Agents server still needs `ANTHROPIC_API_KEY`, right?**

No. A Claude API key is needed only when `inference.provider`, the setting that picks where model calls go, is `anthropic`. Under `bedrock`, `vertex`, `foundry`, or `gateway`, the server needs no Claude API key, and it ignores three variables:

* `ANTHROPIC_API_KEY`
* `ANTHROPIC_AUTH_TOKEN`
* `ANTHROPIC_BASE_URL`

On `bedrock`, the server authenticates with your AWS credential, so setting `ANTHROPIC_API_KEY` or pointing `ANTHROPIC_BASE_URL` somewhere has no effect.

One exception exists. If you run a model gateway and tell the server to read the gateway's key from one of those variables, the server does read that variable.